**How a repository's approval rules can be bypassed from outside**

Your repository's Claude Approvals rules can be overridden by people who never touch that repository. Two groups have this reach: those allowed to push to the default branch of the config repository, where the organization's rules are set, and those allowed to create a repository named `claude-config` in the GitHub organization. Either group can define organization-wide rules or use `nested: bypass`, the setting with which a parent policy file bypasses rules below it.